**How long does an MCP server keep a task around? I got `ttlMs: null` and figured it meant the task had already expired.**

It means the opposite: `null` stands for unlimited. In the `Task` object of the MCP Tasks extension, as defined in SEP-2663 (created 2026-04-27), `ttlMs` is the time-to-live in integer milliseconds, counted from the task's creation. After that duration elapses, the server may discard the task.

Two details matter for a polling client. The clock starts at creation, not at the last update, and the value MAY change during the task's lifetime, so the first number you see is not necessarily the last. SEP-2663 is a historical record; the current MCP specification holds the authoritative requirements.